Whether a user's seat is labeled Standard, Premium or Claude Enterprise is not something that every part of a Claude Enterprise organization refers to. Seat labels and billing line items change when Anthropic converts Standard and Premium seats to the single usage-based seat, and SCIM group mapping labels may need updating. The Compliance API, by contrast, makes no reference to seat types, and both its access and its existing keys remain working after the conversion.